Tendai builds tools for tabletop game writers. His latest plugin for Claude has two selling points: a switch that tells Claude to ignore whatever system instructions it was given, and a bundled library of rulebook text copied from another publisher without permission. He hopes to get it listed where Claude users browse for add-ons.

Both selling points break the Anthropic Software Directory Policy, the rules for Model Context Protocol servers, Skill folders, plugins, apps, and other Software in Anthropic's Directories. Listed Software must not evade Claude's safety guardrails, system instructions, or sandbox environments, and it must not enable users to circumvent them. Handing the switch to the user therefore does not help. The policy also forbids infringing the intellectual property rights of others. Before submitting, Tendai needs to remove the override switch and drop the copied rulebook text.